One half of a ticket-resale company writes TypeScript and the other half writes Go. The TypeScript engineers hand Claude a plain JSON schema through `jsonSchemaOutputFormat()`, which transforms it by default. A Go engineer, whose listing schema is a `map[string]any`, asks whether his SDK can do a transforming step too, before he writes one by hand.

It can. Both teams use structured outputs, the Claude API feature that makes Claude's response follow a JSON schema. In the Claude Go SDK, passing a map schema through `BetaJSONSchemaOutputFormat()` has the SDK transform it. That function is used on the beta API.

The other route is to place the map directly in the `Schema` field of `anthropic.JSONOutputFormatParam` for `client.Messages.New`. In that case he prepares the map himself: `additionalProperties` is `false` on every object, and unsupported features, which return a 400 error, are removed.